A personal trainer pastes a client's height, weight, goal and diet into a request for a meal plan. A friend insists that she must wrap the details in labels such as `<athlete_information>`. Those labels are XML tags, once a recommended way to add structure to prompts. Anthropic's "Best practices for prompt engineering for 2026" (November 10, 2025) says modern models are better at understanding structure without them.

For most use cases, the article says, clear headings, whitespace and explicit language such as "Using the athlete information below..." work just as well with less overhead. It names three cases where tags might still help: extremely complex prompts mixing multiple types of content, a need to be absolutely certain about content boundaries, and work with older model versions. With four short details and one request, the trainer can use that plain lead-in sentence.